In the Parameter Fixation Strategy reference of Anthropic's bio-research plugin, "Fix the Tool" means committing to an experimental method and letting the system and question vary. The reference calls it a good choice for a scientist who is developing or mastering a technology. It enables finding the best applications and comparing across systems. The illustration given is: "I'm building a new microscopy method; I'll find the most impactful uses".